**Q: If I spend a week perfecting the system prompt for our Claude-based recipe helper, does that earn it the non-promptable label?**

Not without more work in the product. On Claude Platform, an offering counts as non-promptable only when it has limits that your product enforces. A system prompt helps, so the week isn't wasted, but a prompt alone isn't enough.

The recipe helper also has to restrict what end customers can send, what they can see, or both. You could have Claude return recipe IDs through structured outputs so that your code looks up and displays your own recipes. You could also write every instruction yourself and give customers no way to change the system prompt or choose Claude's tools.